**We already have a key sitting in AWS KMS. Do we have to create another for Claude, and can we keep it scoped to only some workspaces?**

A new key isn't required. To use an existing AWS KMS key as a customer-managed encryption key (CMEK) for Claude, replace its key policy with the CMEK policy that grants Anthropic's IAM role access. Check first whether that key already protects Claude data, because in that case the replacement policy needs one additional statement.

Scoping is supported too. You can limit the key to particular workspaces by listing the compartment IDs of those workspaces.